Leads gathered in the field, whether by a QR code, a link or a form placed at an event, a booth or a site, add up to a capture operation that its operator may want to question directly. Pocket Capture is the product that handles this kind of capture, and its Claude marketplace connector, Mojo — Pocket Capture, lets the operator ask Claude about it conversationally.